**Container wrapping for untrusted stdio servers in MCP Inspector v2**

`docker run` can serve as the stdio command in MCP Inspector v2, which isolates a stdio MCP server that you do not trust:

```
docker run -i --rm --network none <image>
```

Without such a wrapper the server is a process running with your user's privileges, so connect only stdio servers that you would trust with the Inspector's stored secrets. HTTP and SSE servers run no local code and need no process isolation.